A few rules per week is roughly what a skilled detection engineer might write, since every rule demands close knowledge of the log source and the attack technique and careful tuning to keep false positives low. New SaaS tools or changed configurations leave those rules behind, while AI-powered threats can move from initial access to data exfiltration with minimal human intervention. This gap between threats and defenses is the challenge described in Anthropic's case study of Artemis, a cybersecurity startup that builds on Claude.